The request ID is one of four details that the Anthropic Terraform provider (beta) reports when the API returns an error. The other three are the error's message, its type and the endpoint. Copy the request ID when you report a problem, and include it in an issue in the provider's GitHub repository, `anthropics/terraform-provider-anthropic`, at https://github.com/anthropics/terraform-provider-anthropic/issues.